**Q: My understanding is that Presien's /loop keeps working overnight and saves the less urgent items for the morning. Have I got that right?**

A: Yes. /loop, Presien's Claude-powered platform for construction and mining worksite data, runs continuously, 24 hours a day, and reviews events as they happen. Critical detections trigger immediate attention, while the others are queued for morning review. By the time the safety manager starts the day, the analysis is ready. The detections come from Presien's computer vision models on heavy machinery, which flag things like a worker in a blind spot or a vehicle moving without a spotter.